An organization that wants to see the request and response of a message that Anthropic flagged for its review can fetch it through the beta Compliance API on the Claude Platform. The call is `GET /v1/compliance/review/items/{item_id}`. When a user profile was recorded with the message, the `anthropic-user-profile-id` header carries the ID of that profile. This endpoint goes by the name Get Review Item.